**Questions and answers: watching a Claude Agent SDK research agent and collecting its output**

These answers apply to the Claude Agent SDK for Python and to the Claude Cookbook's research module, `research_agent/agent.py`.

*How do I see what the agent is doing while it works?*
Pass each message to `print_activity()`, a helper from the Cookbook's shared utilities that shows the agent's actions in real time. With `ClaudeSDKClient`, the place for it is the loop over `receive_response()`, which yields messages until the agent completes.

```python
from claude_agent_sdk import ClaudeAgentOptions, ClaudeSDKClient
from utils.agent_visualizer import print_activity

async with ClaudeSDKClient(
    options=ClaudeAgentOptions(
        model="claude-opus-5-5", allowed_tools=["WebSearch"], setting_sources=[]
    )
) as research_agent:
    await research_agent.query("What is Anthropic?")
    async for msg in research_agent.receive_response():
        print_activity(msg)

    await research_agent.query("What are some of their products?")
    async for msg in research_agent.receive_response():
        print_activity(msg)
```

*Does the second prompt in that code know what "their" refers to?*
It does. Both pairs of `query()` and `receive_response()` run inside the same `async with` block, so the later one remembers the results of the earlier one.

*What if the activity should go to my own logging or monitoring code?*
Use `get_activity_text()` from the research module. Its purpose is to extract the activity text so that a custom handler can process it.

*Why does the module's `send_query()` draw a card in my notebook?*
`send_query()`, the module's main function for research queries, has a `display_result` parameter whose default is `True`. That setting renders the response as a styled HTML card in Jupyter notebooks.

*How do I get plain text for further processing?*
Call `send_query()` with `display_result=False`. It then returns only the text result, which is the form intended for programmatic use.